**Where do pre-call and post-call checks go for custom tools?**

Checking a custom tool's input before running it, or inspecting its result afterward, fits directly in your client on Claude Managed Agents (beta). The tool function runs in your process, and each call reaches your client as an `agent.custom_tool_use` event before any reply is sent. Put the checks there. This applies to custom tools; built-in tools run inside the session sandbox and are reviewed through `permission_policy`. For custom tools, the client-side handler takes over from the `PreToolUse` / `PostToolUse` hooks of the Claude Agent SDK.